After a container restart, the developer of a fantasy-football stats updater goes looking for yesterday's shell history and finds that it was only ever printed to the console.

The updater uses the Claude API's bash tool (`bash_20250124`), running Claude's requested commands through this Python audit wrapper. Here `session` wraps a persistent bash process, and its `execute_command` method returns a command's output:

```python
import logging

logging.basicConfig(level=logging.INFO, format="%(asctime)s %(message)s")


def execute_and_log(session, command):
    logging.info("command=%r", command)
    output = session.execute_command(command)
    logging.info("output=%r", output[:200])  # first 200 characters
    return output
```

The wrapper records the command first, runs it, and then records the first 200 characters of the output while returning the full text. These records go to `stderr` by default, which explains the missing history. To keep them, the developer must point the logging at a file or at the team's logging pipeline.